**Timeline: one project's life under the Anthropic Terraform provider**

This follows a Claude Managed Agents project on the Claude API from setup to shutdown. The provider is in beta.

**Week one: the workspace.** An admin applies a configuration that creates the workspace and stops there. Agents, environments and vaults wait for a second configuration, because the provider authenticates ahead of planning and acts wherever its credential points. Creating a workspace and managing Managed Agents resources inside it cannot happen in the same `terraform apply`.

**Week one, later: the contents.** A developer gets a credential for the new workspace:

```
ant auth login --profile <new name> --workspace-id <id>
```

The second configuration runs under that credential, and its provider block sets `workspace_id`. With a login like this one, the setting does not pick the workspace. It is a check: if the credential turns out to act in a different workspace, the provider stops.

**Week two: the first secret.** On Terraform 1.11 or later, the developer declares a variable with `ephemeral = true`, passes it to the resource's write-only argument (the one ending in `_wo`), and sets the matching `_wo_version`.

**Month four: a new secret value.** The variable receives the replacement, and `_wo_version` is changed so that the new value is sent.

**Month nine: retiring a skill.** Before destroying an `anthropic_skill`, the team confirms that no version is still wanted, as all of them are deleted together.

**Final week: shutdown.** Destroying the workspace archives it permanently and ends its API keys. The project owner reads the plan first, and `terraform destroy` runs only after they agree.